**Giving a bug-fix session a finish line**

A Claude Tag session working on a bug from Slack can check its own work when the request spells out what a finished result looks like. Passing CI and a pull request that points back to the Slack thread are two such checkable conditions. You supply them by ending the message to `@Claude` with a sentence like "Done means CI is green and the PR links back here." That closing sentence is the prompt's definition of done.